The portfolio skill in the ip-legal plugin of Anthropic's claude-for-legal repository fixes how each deadline report begins and ends. Claude is told to prepend the work-product header defined under Outputs in `~/.claude/plugins/config/claude-for-legal/ip-legal/CLAUDE.md`. It is also told to close the report with this caveat line: "Computed from portfolio register. Verify each deadline against the USPTO/WIPO/registry of record before filing or paying." The register is the skill's own `portfolio.yaml` file of assets and computed deadlines.